Developers who reach Claude through Claude Platform on AWS, Claude Models on Google Cloud (Anthropic managed), Microsoft Foundry (hosted on Anthropic), or the Claude API itself can all let Claude invoke their tools from a script in a sandboxed container. These four platforms offer the capability, named programmatic tool calling, and in every case the Messages API is the way to use it, with a model supported on that platform.